# Design note: presenting MCP prompts in an AI application

This note covers an AI application that connects to Model Context Protocol (MCP) servers under protocol version 2026-07-28. A prompt is a reusable, parameterized instruction template that a server offers, such as `plan-vacation`.

**Constraint.** Control over prompts belongs to the user. A prompt runs when the person explicitly invokes it, so the design has no automatic trigger. The protocol doesn't dictate the interface, and implementers can build whatever feels natural in their product.

**Principles for the interface**

1. Users can easily find out which prompts exist.
2. Each prompt comes with a clear description of what it does.
3. Entering arguments feels natural, and the input is validated.
4. The template behind the prompt is shown transparently.

**Entry points.** Four patterns are typical:

| Pattern | What it offers |
| - | - |
| Slash command | Typing "/" lists prompts such as /plan-vacation |
| Command palette | Searchable access |
| Dedicated button | A place for frequently used prompts |
| Context menu | Suggestions of relevant prompts |

**After submission.** Once the user has chosen a prompt and filled in its arguments, the client sends a JSON-RPC request with the method `prompts/get`. Its `params` contain the prompt's `name`, an `arguments` object and `_meta`. This excerpt shows the first two:

```json
{
  "name": "plan-vacation",
  "arguments": {
    "origin": "New York",
    "destination": "Barcelona",
    "departureDate": "2027-06-15",
    "returnDate": "2027-06-22",
    "budget": "3000",
    "travelers": "2"
  }
}
```

Prompt arguments have no types, and every value travels as a string. A form may collect the budget or the traveler count in a numeric field, but the client has to send `"3000"` and `"2"` in quotes.